The operations crew at a catering company mostly talks to Claude in the main flow of their Slack channel and rarely opens threads. Their admin, Jonas, has just changed Claude's access for the channel. He knows that running threads keep their old skills, plugins, and custom instructions, and he worries that the main conversation, which never really ends, is stuck the same way.

Claude Tag handles the channel's top level differently. Outside any thread, Claude works from one long-lived channel session. After a configuration change, Claude replaces that session when the next channel message arrives, and top-level replies reflect the change from that point on.

So once Jonas has changed where a bundle applies, the crew's next message in the channel brings the replacement session, and Claude's top-level replies follow the new configuration.